**Memory stores in self-hosted sandboxes: beta on the Claude API**

Memory stores in self-hosted sandboxes are part of Claude Managed Agents. They let a session that runs on your own environment attach stores, which your worker downloads into the sandbox and syncs back. The feature's status on the Claude API is beta, and its beta header is `managed-agents-2026-04-01`.